What you may create in the Claude Console depends in part on your organization role. Holding the organization admin role opens two kinds of Developer API key: a service account key, which no other role can create, and a personal key scoped to the organization. With the organization developer role, only the latter of those two is available, the organization-scoped personal key.